# Approving a plugin tool once for later sessions

A user of Claude Desktop on 3P who doesn't want repeated prompts for a plugin's remote MCP tool can save an approval from the Claude tab, even for a plugin the organization didn't supply, unless administrator settings override it. The saved approval is narrow: one tool, one plugin's server, one address, stored on that device. It skips the prompt in later sessions and conversations in **Manual**, while **Auto** calls still go through the safety classifier. The button is **Allow for all tasks**, and removal happens under **Plugins** on the plugin's page.